**The vendor says their API uses OAuth with no user sign-in. Claude Tag lists two OAuth 2.0 credential types for custom connectors, and I can't tell them apart.**

Look at what you authenticate with. If you hold a client ID and a client secret, choose **OAuth 2.0 client credentials**, which is for machine-to-machine OAuth.

If the API instead accepts a JWT (JSON Web Token) signed with your private key and hands back an access token in exchange, choose **OAuth 2.0 JWT bearer**. DocuSign is an example of an API that works this way.

In short, a private key for signing points to JWT bearer, while an ID and secret pair points to client credentials. The vendor's API authentication docs will say which flow they expect.